**Q: Am I right that in the claude-agent-sdk-python workflows, a tool call outside a step's allowed tools isn't simply let through, but goes to some kind of review?**

Yes, for tool calls that need permission. In the anthropics/claude-agent-sdk-python repository, every workflow step that runs the Claude Code action passes `--permission-mode auto` in `claude_args`. That covers steps with `uses: anthropics/claude-code-action` and local actions that have a `claude_args` input. Under this auto permission mode, a tool call that needs permission and that the allowed tools do not cover runs only if Claude Code's safety review passes it.

The repository's CLAUDE.md pairs the mode with two more instructions: allow only the tools the job needs, and keep any `--disallowedTools` list that a step already has.